**Q: I'm mocking the HTTP layer for tests and set up a PATCH route for service account updates. The Anthropic Go SDK does use PATCH for that, right?**

No, it uses POST. The beta method `client.Beta.Organization.ServiceAccounts.Update` calls POST /v1/organizations/service_accounts/{service_account_id}. Reading a service account with `client.Beta.Organization.ServiceAccounts.Get` calls GET on that same path, so your mock needs one path with two verbs.

Each method takes a context, the service account ID as a string, and its own params type:

```go
// query is an anthropic.BetaOrganizationServiceAccountGetParams
account, err := client.Beta.Organization.ServiceAccounts.Get(ctx, serviceAccountID, query)

// params is an anthropic.BetaOrganizationServiceAccountUpdateParams
updated, err := client.Beta.Organization.ServiceAccounts.Update(ctx, serviceAccountID, params)
```

Both calls return `*anthropic.BetaServiceAccount` and an `error`.